**Where study design content goes in the protocol template**

Text describing a trial's design belongs under subheadings such as 4.1 Overall Design, 4.2 Scientific Rationale for Study Design and 4.3 Justification for Dose, and nothing is entered immediately beneath the parent heading. That parent heading is Section 4, Study Design, in `FDA-Clinical-Protocol-Template.md`, the NIH/FDA protocol template that comes with the clinical-trial-protocol skill in the anthropics/healthcare repository.